`match.audience` in Anthropic's example federation rule for Okta is set to `https://api.anthropic.com`, the same fixed URL against which Anthropic validates a token's `aud` claim:

```json
"match": {
  "subject_prefix": "0oa1b2c3d4e5f6g7h8i9",
  "audience": "https://api.anthropic.com"
}
```

For tokens to carry that `aud`, the Okta custom authorization server used for Claude API Workload Identity Federation must have its audience configured as `https://api.anthropic.com`. The value is not something a team picks for itself.